`hashicorp/anthropic` is the address that `terraform init` tries when a module uses the Anthropic Terraform provider (beta) without declaring where it comes from, and the command then stops. The repair goes in that module: give it its own `required_providers` entry. Leave `version` out, because only the root module sets it.

```hcl
terraform {
  required_providers {
    anthropic = {
      source = "anthropics/anthropic"
    }
  }
}
```